A user who has no file path ready can still start a deal screen in the private-equity plugin of anthropics/financial-services, Anthropic's financial-services repository on GitHub. In that case Claude is instructed to request the deal materials or a description, while a supplied path to a teaser or CIM (confidential information memorandum) means Claude works from that file:

```
If a file path is provided, use it. Otherwise ask the user for the deal materials or description.
```

This behavior belongs to the `screen-deal` command, whose optional argument carries the hint "[path to CIM/teaser file]".